**Someone pasted our billing API token into a public ticket. Claude uses that token from Slack through a Bundle. What do I actually have to shut off?**

Two things, in two places. First, delete the credential from the Claude Tag Bundle, the container that holds secrets for outside services. Claude loses the access that the credential gave it within about a minute. Second, revoke the token at the billing service, because removing it from the Bundle does nothing to the token itself, and whoever copied it can still use it there.

The Claude Tag API, which is in beta and limited to Claude Enterprise organizations, can do the deletion unless the credential is read-only. A read-only credential is deleted in claude.ai. Deletion can't be undone.